Time alone doesn't clear the notes Claude saved in Slack, the scopes configured for a workspace or channel, the links between Slack and Claude accounts, or scheduled and run-once tasks that haven't ended. Anthropic holds them until someone takes an action in Slack or in Claude admin settings that deletes them. Transcripts of sessions last just as long unless a retention period deletes them first. These are the retention rules for Claude Tag data.